**Q: We already use Claude for Government. If we switch to the desktop app, I believe our old conversations can come along and IT can roll it out with its usual device tools. Do I have that right?**

You have both parts right. When Anthropic announced general availability of Claude for Government on September 30, 2026, it said existing customers can move to the desktop application and bring their conversation history with them through an in-app import, so the transfer happens inside the application. For rollout, the application deploys through standard agency MDM (mobile device management) platforms, the tools that IT teams use to install and manage software on agency devices.